**When a lead list is not really a ranking (Small Business plugin)**

An ordered lead list can look like a ranking even when the recency and engagement scores had no data behind them. Anthropic's Small Business plugin instructs skills to state that the signals are empty in that case, to avoid presenting the order as ranked, and to rely on the mailbox cross-check instead. The plugin's `crm-of-record.md` traces this case to a Zoho CRM field that every deal may have filled in while every open lead has it null: `Last_Activity_Time`.